An operations lead at a small publishing house is comparing ways to let staff handle their Cloudinary library through Claude. Her question is about breadth: how many separate actions are on offer, and in which areas?

The Claude marketplace listing for the Cloudinary Asset Management MCP Server names 23 tools. Grouped by the kind of job, they cover:

- asset upload and editing, such as `upload-asset` and `asset-update`
- listing and search, such as `list-images` and `search-assets`
- folders, such as `create-folder`
- asset relations, such as `create-asset-relations`
- archives and backups, with `generate-archive` and `download-asset-backup`
- usage details, with `get-usage-details`
- transformations, with `transform-asset` and `get-tx-reference`

She can check her staff's routine chores against these seven areas and see which named tool on the listing matches each one.